# Which Managed Agents event answers your question?

The events listed by `GET /v1/sessions/{session_id}/events` in the Claude Managed Agents beta API serve different monitoring needs. Pick the event by the question you are asking.

**How many tokens has the session used?** Read `usage` on a `session.usage` event. Use `input_tokens` and `output_tokens` for totals over all turns, `cache_read_input_tokens` for prompt cache reads, and `cache_creation` for tokens spent creating cache entries, split by cache TTL. Server-executed tools are tallied in `server_tool_use`, and `list_cost` sits in the same object. All of these fields are optional.

**How much runtime is being priced?** Use `usage.active_seconds`. It accumulates the seconds in which one or more of the session's threads had running status, and runtime cost is priced on it. Summing per-thread durations yourself gives too large a number when threads overlap, because concurrent activity is counted a single time.

**Did the agent start background work?** Look for `workflow_run.created`. A workflow run is background work the agent launches to execute a plan it wrote as a program. The event comes once per run, ahead of that run's other `workflow_run.*` events, and supplies the `workflow_run_id` that all of them share.

**Is a given run executing right now?** For a run that has not ended, compare its latest status events. `workflow_run.status_running` marks the first start of execution and every resume after idleness, while `workflow_run.status_idle` marks every transition to idle, regardless of cause. Do not assume that running comes first, since a run that starts idle emits the idle event first. Do not wait for a resume either: a run that ends while idle emits no running event before `workflow_run.status_ended`.